**`inference_data_privacy.transcripts_storage` in Update Workspace**

`transcripts_storage` is a member of `inference_data_privacy` in the Claude API's beta Update Workspace method (`POST /v1/organizations/workspaces/{workspace_id}`). It sets where copies of the Workspace's transcripts and its cases go once the change takes effect. Cases are Anthropic's safety findings about those transcripts. `external` sends the copies to the External Storage that `external_storage_id` names. `internal` means no External Storage, so no more copies are made. The member is unchanged when omitted, cannot be null, and requires the `anthropic-beta` value `efs-2026-10-01`.